`pause_after_compaction` is a boolean on the `compact_20260112` edit, which enables threshold compaction (automatic summarization of older context, in beta) in the Claude Messages API. Set to `true`, it makes the API pause once the compaction summary has been generated. During the pause, the developer can add content blocks, such as preserved recent messages or specific instruction-oriented messages, before the API continues with the response. The default is `false`.